# Questions and answers: the security policy of the K-12 teacher skills repository

**What project does the policy cover?**
It is the SECURITY.md file of anthropics/k12-teacher-skills, a GitHub repository maintained by Anthropic. The repository contains four agent skills that come with Claude for Teachers: `k12-lesson-plan-creation`, `k12-lesson-differentiation`, `k12-lesson-prep` and `k12-check-for-understanding`.

**How does Anthropic describe the importance of security?**
In the policy, Anthropic names the security of its systems and of user data as its top priority.

**What is Anthropic's stated attitude toward outside researchers?**
The company writes: "We appreciate the work of security researchers acting in good faith in identifying and reporting potential vulnerabilities." The appreciation is expressed for researchers who work in good faith.

**Where is the security program run?**
HackerOne hosts it. According to the policy, Anthropic manages its security program on that platform.

**A researcher has confirmed a vulnerability in the project's functionality. Where does the report go?**
Anthropic asks that it be filed with the HackerOne submission form at https://hackerone.com/4f1f16ba-10d3-4d09-9ecc-c721aad90f24/embedded_submissions/new. The request applies to any validated vulnerability in that functionality.

**Does SECURITY.md mention a bug bounty?**
Yes, under the heading "Anthropic Bug Bounty." That part of the file is a single pointer: the Bug Bounty Program Guidelines are defined on Anthropic's HackerOne program page, https://hackerone.com/anthropic. Someone who wants to read the guidelines goes to that page, while someone ready to report a validated vulnerability uses the submission form.